During prototyping of a birdwatching trip-log agent, a developer pasted keys into scratch files and no longer remembers which ones. A security check for Claude Managed Agents (beta) can help him locate them. Besides comparing an agent with the guide "Secure your Managed Agents deployment", `/claude-api managed-agents-secure` searches the files in the current folder for text that looks like a secret key. The subcommand belongs to the `claude-api` skill bundled with Claude Code.

The search runs by default, and he can ask the skill not to do it. The output lists only the names of matching files, so he opens each one himself. The skill changes nothing, which leaves the cleanup to him. He should start from the project folder, with a current Claude Code (`claude update`) and the `ant` CLI set up for the agent's workspace.